Anthropic's Sep 2, 2026 changelog entry on the commerce agents blueprint reported two results from retailers running shopping agents on Claude. According to Anthropic, those retailers had seen carts up to 35% larger and shoppers 60% more likely to complete a purchase. A shopping agent acts for the customer, and it is one of the two kinds of agent that the blueprint covers, alongside a merchant agent that acts for the store.